**Enum types missing after a Claude SDK upgrade: did the wire format change?**

*A bunch of tiny enums with one member disappeared when we upgraded. Should I worry that our requests look different now?*

No. The SDK sends and reads the same JSON as before. Earlier SDK versions gave a required field with only one possible value its own enum type containing a single member. In the versions for Claude API version `2026-10-21`, such fields are constants and those enum types have been removed. The change applies to the C#, Go, Java, PHP, and Ruby SDKs, along with one flag in the `ant` CLI. Your work is in code that names the removed types, such as `BetaManagedAgentsTextBlockType` in C# and Go.